An engineer automating shipping labels wants Claude cleared in advance to run her weight conversion function. She is unsure what string to put on the list, and her first guess is the function's short name.

The Claude Agent SDK pre-approves a custom tool, a function you define for Claude to call, when it appears among the allowed tools. For a tool named `convert_units` on a server registered as `converter`, the entry is `mcp__converter__convert_units`, with double underscores between the parts.

In Python the option is `allowed_tools`:

```python
options = ClaudeAgentOptions(
    mcp_servers={"converter": converter_server},
    allowed_tools=["mcp__converter__convert_units"],
)
```

In TypeScript it is `allowedTools`:

```typescript
options: {
  mcpServers: { converter: converterServer },
  allowedTools: ["mcp__converter__convert_units"]
}
```

The string is identical in both languages, and only the option name changes. `converter_server` and `converterServer` are the in-process MCP servers that wrap the tool.